An engineering manager at a fintech company has two questions about using Claude Code in the firm's single giant repository. One feature will touch the shared payments library and the web app at once, and he is not sure how to run it. Separately, several teams have started editing the common configuration, and nobody is clearly in charge.

Both come up in Anthropic's article "The path to an AI-native SDLC: where and how to start" (December 17, 2026), which lists the more careful setup that a very large monorepo needs. When a change crosses packages, the article advises planning it first and keeping it in one session. For the shared setup, it advises giving it one owner. The manager would therefore plan the payments feature before building it in a single Claude Code session, and name one person responsible for the common setup.